**Amazon Bedrock and schema enforcement failures**

Amazon Bedrock handles a structured outputs schema mismatch differently from the Claude API, where models later than Claude 5.5 can return a 200 response with `stop_reason: "schema_enforcement_failed"`. On Bedrock, the request returns a 400 error, or a stream ends with an error. For JSON outputs, the 400 error says "the response could not be completed to match the schema." The error on a stream might not give the reason.